Claude Managed Agents supplied the agent infrastructure for ARIA (Adaptive Runtime Intelligence), a factory-maintenance project entered in Anthropic's Built with Opus 4.7 hackathon. Co-builder Adam Hnaien put a time estimate on its effect. Relying on infrastructure that Anthropic already hosts, so that the team could build the product around it, was in his words "the difference between shipping ARIA in five days and shipping ARIA in five weeks." The comparison is Hnaien's own estimate.